**Giving a federation rule a second workspace that Terraform maintains**

A federation rule's own `workspace_id` covers a single workspace. To reach a second or third one with the Anthropic Terraform provider, declare an `anthropic_federation_rule_workspace` for each additional workspace. Declaring it this way means that a disable made outside Terraform doesn't last: you see it in the following plan, and the following apply enables the rule in that workspace again. One caveat applies to rules whose `applies_to_all_workspaces` is `true`: they are already enabled in every workspace, so only the `workspace_ids` list is affected.